**Q: Which Claude API flag means "sandbox code calls this tool, not the model itself"? I went looking for something like a disable-direct switch.**

You express that through what you leave out of the tool's `allowed_callers` array, the property that restricts who can call a tool. Name the code execution caller and omit `"direct"`:

```json
"allowed_callers": ["code_execution_20260120"]
```

That setting guides Claude to call the tool only from within code execution, meaning code running in a `code_execution_20260120` or later sandbox. Removing the property altogether has the opposite effect, because an omitted `allowed_callers` defaults to `"direct"`.

To see who made a given call, read the `caller` field on the response's `tool_use` block. On a user-defined tool, this caller can't be combined with `strict: true`.